Someone following an agent through a long job mostly wants two pieces of information after each step: the finding, and the next move. Models such as Claude Fable 5.2 write exactly that between tool calls, in a short note addressed to the observer. The note is separate from the model's reasoning and should not be read as such. Claude Platform calls it a progress update, and the beta Messages API setting `thinking.display: "updates"` (beta `thinking-display-updates-2026-08-18`) gives the app its text.